The `AccountRootAdmin` statement gives your own AWS account every KMS action on the key in the sample policy for a customer-managed encryption key (CMEK) on Claude Platform on AWS. Unlike the two service principal statements in that policy, it has no `Condition` block.

```json
{
  "Sid": "AccountRootAdmin",
  "Effect": "Allow",
  "Principal": {
    "AWS": "arn:aws:iam::<AWS_ACCOUNT_ID>:root"
  },
  "Action": "kms:*",
  "Resource": "*"
}
```

Swap `<AWS_ACCOUNT_ID>` here, and wherever else it occurs in the policy, for the ID of the AWS account hosting your organization.